An author of a Model Context Protocol extension may skip incubation and go straight to a formal proposal, since a period of prototyping first is encouraged but not required. An author who does incubate gains material to cite: the experimental repository and any reference implementations developed there MAY be referenced to demonstrate practicality. Either way, official status comes through the standard SEP process on the Extensions Track. SEP-2133, created 2025-01-21 and now a Final historical record, lays out this route from experimental extension to official one.